Marco started an upgrade in one terminal:

```bash
npm install -g @anthropic-ai/claude-code
```

In another terminal he launched a background task at the same moment, and it failed with `EACCES: permission denied`.

The two actions collided. Claude Code's background sessions, managed in agent view (`claude agents`, research preview), need a background service, and that service can fail to start while npm is replacing the binary. For npm installations, Claude Code v2.1.246 began waiting up to ten seconds for the install to finish and retrying before reporting the error. Version 2.1.257 later made opening or dispatching a session keep waiting up to two minutes while another Claude Code process downloads an npm update.

If Marco still sees `EACCES: permission denied` during his upgrade, he can let the install finish and then dispatch again.